An integrations specialist at an ad-buying technology company is getting her firm's platform set up with PubMatic. She has to hand over the platform's details and the settings needed for launch, and she asks whether she can do that from Claude.

She can if her PubMatic account is a Demand Partner account. For that account type, the PubMatic MCP connector for Claude supports DSP onboarding, which means submitting DSP details and go-live configuration. She connects her PubMatic account to Claude through the connector and works in natural language. The account type is the condition to check first. The connector's available tools depend on it, and only the tools that the authenticated account is entitled to are shown.